**Client, key and workspace details of an App Attest attempt**

Three details can describe an attested mobile device's attempt to exchange an Apple App Attest assertion for Anthropic API credentials. The workspace that the minted token is bound to is given by tagged ID in `workspace_id`. The device's attested key identifier appears as a truncated hash in `kid_hash`. The registered external client it presented, such as "clid_01HXZ4J2N8K5P7R9T3V6W1Y4M0", is in `external_client_id`. The Claude Compliance API's `GET /v1/compliance/activities` nests all three, each optional, inside the optional `event_data` object of `platform_app_attest_authentication`.